`Content-MD5` is a base64 response header that the Compliance API's Download Code Artifact Content endpoint sends when it is available. It is always on the ZIP of a Claude Doc or a Claude Sheet. On a single file it appears only if the file is stored uncompressed. It never appears on a ZIP archive of a version's files. Whenever the header is present, check the downloaded body against it.